**Defensive coding and Abstractions rules in Anthropic's overengineering prompt**

The Defensive coding and Abstractions rules belong to Anthropic's sample prompt for minimizing overengineering, which Claude Opus 4.5 and Claude Opus 4.6 tend toward. One limits where Claude adds checks, and the other limits the reusable structure it builds:

```text
- Defensive coding: Don't add error handling, fallbacks, or validation for scenarios
that can't happen. Trust internal code and framework guarantees. Only validate at system
boundaries (user input, external APIs).

- Abstractions: Don't create helpers, utilities, or abstractions for one-time
operations. Don't design for hypothetical future requirements. The right amount of
complexity is the minimum needed for the current task.
```